The `lapsed` activity, which the Activity Feed of Anthropic's Compliance API records when a Security posture attestation ends automatically, has limits in coverage. An attestation of a manual security control never gets one. Not every change that could end an attestation produces a `lapsed` activity. Attestation end dates are incomplete as well: not every end date that arrives gets an activity, so a consumer should not wait for one.